Grouping Claude models by family doesn't require picking apart model ID strings. A model picker that should show Claude Opus 4.5 and Claude Opus 4.6 together can rely on both reporting the value `opus`, and it should handle `null` for any model that belongs to no line. That value comes from `line`, a field that the Models API endpoints `GET /v1/models` and `GET /v1/models/{model_id}` began returning on October 1, 2026.